Checkpoint 2 in canva-creator, a skill in Anthropic's small-business plugin (GitHub repository anthropics/knowledge-work-plugins), closes the stage in which Canva designs are generated for social posts. It counts as satisfied once the business owner has picked one design for each row of the posting calendar. If the owner asks for a regenerate, the skill tells Claude to regenerate only that one candidate design.